What should go into a diligence workbook for a chain of outpatient clinics? A junior associate faces this on her first healthcare deal, with a Confidential Information Memorandum (CIM) on her desk and no template for the operating numbers. Her team uses the investment-banking plugin from Anthropic's financial-services GitHub repository, whose datapack-builder skill builds standardized Excel data packs from CIMs and filings.

For healthcare and services companies, the skill names six key metrics to capture. Two describe the size of the business: locations or facilities, and providers or employees. Patients or visits are the volume metrics. The remaining three are revenue per visit, payor mix and same-store growth. The associate can take these six as rows for the clinics' operating metrics, and each number in them has to trace back to its source document.